**A menu option that shows for some members and not others**

Priya runs the help desk at a logistics company with a Claude Enterprise plan. Yesterday she checked a dispatcher's combined permissions from the "⋮" menu in Organization settings > Members. Today the same menu on a warehouse manager's row lacks that choice, and she suspects a bug.

The behavior is expected. "View effective role" appears only when two conditions hold: the member's role is set to "Custom," and the member has at least one custom role assigned through a group. The warehouse manager has the built-in User role. Members with a built-in role (User, Admin, Owner, or Primary Owner) take their permissions straight from that role, so no combined result needs computing. A member set to "Custom" who has no custom role through any group won't show the option either.